Callum had Claude Code delegate part of a migration to a helper agent, which came back with a plan awaiting approval. He started typing a comment and saw the card move to the rejecting choice, which he had not intended.

The helper is a subagent, and the card for approving a subagent's plan was changed in Claude Code 2.1.326 (November 16, 2026). It was set to two choices: "Yes, and switch to default (ask each time) for this session" and "No". They are chosen with the arrow keys and Enter, and typed text moves to No. To approve, Callum uses the arrow keys to select the Yes choice and presses Enter without typing anything. He should read its wording first, because approving also switches the session to default, where it asks each time.